Players of a text-adventure game report that the narrator has gone silent. The developer first suspects the last deploy, then opens the server logs and finds every Claude API call returning the same text:

```text
Your credit balance is too low to access the Anthropic API. Please go to Plans & Billing to upgrade or purchase credits.
```

Claude API requests return this message when the organization's credit balance is exhausted. In this case, the monthly API credits included with his Claude Ultra plan are spent and no purchased credits remain.

He has two options. He can let requests stay stopped until the next monthly credits arrive, or he can go to the Claude Console Billing page (`platform.claude.com/spending/billing`) to purchase credits or turn on auto-reload.